**Q: New to all this, and I don't have any accounting software yet. What is Claude supposed to do when I set up Anthropic's Small Business plugin?**

The plugin's smb-onboard skill tells Claude to ask about the tool category first, for example "Let's start with your bookkeeping — what do you use?", and then connect whatever the owner names. In its example, an owner answers "Xero" and Claude explains how to authorize that connection. For an owner with nothing in the category, the skill has Claude say what the zero-connector path gives them, meaning what the plugin can do with no tool connected. Claude is also to name the category rather than a product, as in "once you have a bookkeeping tool connected, this gets deeper."